Pushwoosh ManyMoney, the Claude marketplace plugin for working with a Pushwoosh project through an AI client, lists a set of creation tools. They include `create_account_group`, `create_account_invite`, `create_api_token`, `create_application`, `create_application_group`, `create_campaign`, `create_cloud_page`, `create_dashboard` and `create_dashboard_widget`. Every one of these names begins with `create_`, followed by the kind of object it concerns.